An AI assistant that needs current Mastercard APIs, documentation and guides can be connected to Mastercard's developer platform through a plugin in the Claude marketplace. That plugin is named Mastercard Developers, and its page is at claude.com/marketplace/plugins/mastercard-developers. Its description opens with the sentence "Connect your AI assistant to Mastercard's developer platform."